**Typical uses of Claude's bioRxiv connector**

Claude's bioRxiv connector has three typical uses. Literature monitoring keeps a researcher current before formal publication, with prompts like "Find all neuroscience preprints posted in the last 30 days related to Alzheimer's disease". Publication tracking shows which preprints reach peer-reviewed journals, for instance those published in Nature journals in the past 6 months. Funding agency output monitoring finds a funder's preprints by ROR ID, an organization identifier, and follows their publication outcomes.